Four questions are put to each supplier bid, one at a time and with evidence. Is the cost comparable, meaning a per-unit price at the quantity break, a stated currency, and tooling and MOQ known or flagged? Is the supplier approved for the process, or its requalification named? Does the lead time meet the first article date? Are the spec and all mandated clauses accepted as written? Claude for Manufacturing's supplier-quote-request skill derives the status "ready for buyer review" from the answers and never treats it as a separate item to tick.